**Is there a Claude Academy lesson that shows the whole 4D thing applied to a real small-business workflow, instead of one piece at a time?**

Yes. Look at "Tying it all together", a lesson in the Claude Academy course AI Fluency for Small Businesses. Its video runs 10 minutes and uses all four dimensions of the 4D Framework (Delegation, Description, Discernment and Diligence) in a single build: a practical workflow automation for common small business tasks. The goal is a repeatable workflow augmented with AI. By the end, you should be able to pick which repetitive tasks suit automation and which stay human-led, write descriptions that guide the workflow, and plan for Diligence when you automate a business process.